The URL check that `web_fetch` applies in Claude Managed Agents (beta) requires an address to have appeared earlier in the session, and it is flexible about the scheme. An address written as `example.com/docs`, without `https://`, can count as having appeared. Links with descriptive labels are less dependable: when a link displays words, such as "Contact support," in place of its URL, `web_fetch` cannot always open it. An address the agent must reach can be sent in a user message.